# Worked Example: Paging Through 45 Items

This example follows the pagination pattern in the Node/TypeScript guide of Anthropic's mcp-builder skill (anthropics/skills repository). The guide targets v1 of `@modelcontextprotocol/sdk` and is for projects that already depend on v1.

A listing tool accepts `limit`, the most results to return, and `offset`, how many to skip:

```typescript
const ListSchema = z.object({
  limit: z.number().int().min(1).max(100).default(20),
  offset: z.number().int().min(0).default(0)
});
```

It then builds a response with six fields:

```typescript
const response = {
  total: data.total,
  count: data.items.length,
  offset: params.offset,
  items: data.items,
  has_more: data.total > params.offset + data.items.length,
  next_offset: data.total > params.offset + data.items.length
    ? params.offset + data.items.length
    : undefined
};
```

Suppose the API holds 45 items, returns full pages, and `limit` stays at its default of 20.

1. The first call uses `offset` 0 and receives 20 items. Because 45 is greater than 20, `has_more` is true and `next_offset` is 20.
2. With `offset` 20, another 20 items arrive. Since 45 exceeds 40, `has_more` remains true and `next_offset` becomes 40.
3. At `offset` 40, only 5 items are left. The total of 45 is not greater than 45, so `has_more` is false and `next_offset` is `undefined`.

Item counts are one limit and text length is another. The guide also sets `export const CHARACTER_LIMIT = 25000;` at module level in `constants.ts` as the maximum response size in characters. If a 20-item result ran past that size, the truncation step `data.slice(0, Math.max(1, data.length / 2))` would keep 10 items and set `truncated` to true. The `truncation_message` would read: "Response truncated from 20 to 10 items. Use 'offset' parameter or add filters to see more results."